When Claude is deployed through Microsoft Foundry, Amazon Bedrock, or Google Cloud's Agent Platform, the place to look for data retention rules is that platform's own policies. A team on one of those three services should not assume that Anthropic's Claude for Enterprise arrangement for Claude Code applies to it. That arrangement, Zero Data Retention (ZDR), is valid only on Anthropic's direct platform.